**I'm new to Jira's query language. Which things can I actually filter issues on?**

JQL, the language for searching Jira issues, filters with clauses. The JQL reference in the jira-api skill of Anthropic's claude-tag-plugins repository lists these, grouped here for reading:

- Where the issue lives: `project`, `component`, `sprint`, `epic` (or `"Epic Link"`), `parent`, `fixVersion`, `affectedVersion`
- Kind and state: `issuetype`, `status`, `statusCategory`, `priority`, `resolution`, `labels`
- People: `assignee`, `reporter`, `creator`, `watchers`, `votes`
- Words: `summary`, `description`, `comment`, `text`
- Dates: `created`, `updated`, `resolved`, `due`, `lastViewed`
- Identity: `key`, `id`

The `text` clause is the full-text one. An epic can be addressed with either `epic` or the quoted `"Epic Link"`.